If a Slack workspace tells Claude "Keep answers brief." and one of its channels says "Answer in the language of the question.", the channel's text is added to the workspace's text. The on/off setting behaves another way: Claude can be off for the workspace and still be switched on by an individual channel. The two cases differ because every Claude Tag setting follows its own inheritance rule, which matters when configuring Claude in Slack through the beta Claude Tag API for Claude Enterprise organizations.